**Design note: the floor under a Claude Managed Agents budget update**

A Managed Agents session budget is a cap, `max_list_cost`, on the token cost of one session at public list prices. The cap can be raised or lowered later through `sessions.update`, which accepts the same `budget` object as `sessions.create`. Amounts are integer strings in cents, so `"500"` is a $5.00 cap and `"1"` is one cent.

One rule limits these updates: the new cap has to be greater than the list cost already consumed. An equal or lower value gets a 400 response. Because of this rule, no update can wedge a session against spending that is already in its history.

The floor is the consumed cost, which may be higher than the old cap. Enforcement happens between model requests, and the Claude Cookbook's paused session showed $0.12 spent under a $0.10 cap. Before choosing a number, call `sessions.retrieve` and compare `usage.list_cost` with `budget.max_list_cost`. The same response holds `status` (`idle` for a paused session), `usage.input_tokens`, `usage.output_tokens` and `usage.active_seconds`.

This Python example needs `anthropic>=0.121.0` and the beta header, and `session` is a paused session.

```python
import anthropic

client = anthropic.Anthropic()
BETAS = ["managed-agents-2026-04-01"]

paused = client.beta.sessions.retrieve(session.id, betas=BETAS)
print("spent, in cents:", paused.usage.list_cost.amount)

try:
    client.beta.sessions.update(
        session.id,
        budget={"type": "limit", "max_list_cost": {"currency": "USD", "amount": "1"}},
        betas=BETAS,
    )
except anthropic.BadRequestError as e:
    print("lower rejected:", e.message)
```

With $0.12 spent, the one-cent cap is refused. The `anthropic.BadRequestError` has the error type `invalid_request_error` and reads "`budget.max_list_cost` must be greater than the session's consumed list cost".